**`insufficient_scope`, `forbidden` and `access_denied` (403 errors)**

`insufficient_scope`, `forbidden` and `access_denied` are the three common 403 errors listed in the Zoom plugin's authorization-patterns reference. `insufficient_scope` occurs when the token is missing a required scope, and the fix is to request additional scopes. `forbidden` occurs when the user lacks resource access, and the fix is to check user permissions. `access_denied` marks an admin-only operation, and the fix is to use an admin account.